**I'm already on Claude Opus 5.5. Will Claude Opus 5.6 cost more, and how much of my request setup do I have to redo?**

Prices are identical for Claude Opus 5.5 and Claude Opus 5.6. Your thinking settings and your tool choice settings also carry over unchanged. Replace `claude-opus-5-5` with `claude-opus-5-6`, or with the ID for your platform.

Begin with two checks. The first is the data retention requirement of Claude Opus 5.6, which you need to meet. The second is whether your code edits earlier turns of a conversation: when you send thinking blocks back to Claude Opus 5.6, the earlier turns must stay unchanged. Breaking either rule can produce a 400 error from the Messages API.